**Token counting with images: what it checks and what it skips**

Token counting, the Claude API endpoint that estimates token cost, respects the `transformations` field. An embedded image marked `"oversized_image": "error"` is rejected there exactly as the Messages API would reject it, so the endpoint shows whether a resize would occur before any inference runs. It has two limits. Images supplied by URL or file ID are rejected, not fetched. And the count is an estimate from the image's dimensions, so a successful result doesn't prove that the image meets the Messages API's request limits.